**Q: Does the remember skill in the CoSens plugin have Claude save everything I say in a conversation?**

It doesn't; its scope is narrower than that. The remember skill tells Claude to save short, confirmed-durable preferences, decisions, conventions and summaries to cosens, using the `memory_write` tool. Two conditions apply in that description: the item is short, and it is confirmed as durable. Long material has a separate route in the CoSens plugin for Claude, where the document skill uploads authorized long files and documents with `document_upload` so that they become searchable memory.